The Common Room `watchlist` skill reports changes within a time window, which is the last 7 days unless the seller gives a start date. The window is stated in the heading of its output. The skill suits a scheduled run, for example every Monday morning, but nothing records when the last run happened. For that reason the scheduled task's prompt should name its own window, such as "since last Monday" or "the last 7 days", chosen to match how often the task runs.